Being an organization Owner qualifies a person to connect a system to Claude Tag in the console, and so does being an admin with full Claude Tag management permission. One of these two is required for the console step, whether the system is a gateway, an AWS role, a Google Cloud identity, or an authorization server. What that person creates on the **Federated agent access** page is called a federated connection.